**Where do I recreate our controls in Claude Enterprise?**

*Moving Claude Desktop from a cloud provider to Claude Enterprise. Which settings replace the old ones for telemetry, SSH, retention and MCP?*

Set these up before migrating:

* For telemetry and network egress of tasks, use your organization settings.
* For Code sessions, use Claude Code's managed settings to control telemetry, SSH host limits and session retention (`cleanupPeriodDays`). Until you set a host list, any SSH host is allowed.
* For remote managed MCP servers, add them as connectors. The Microsoft 365 connector continues to work.

Some controls have no substitute: telemetry opt-outs, the egress list for Code sessions and locally run managed MCP servers.